The ICD-10-CM Coding Skill, included in the Claude for Healthcare plugin, uses verified lookup for the diagnosis codes it extracts from clinical notes. Every code is confirmed against a current ICD-10-CM source rather than recalled from memory. The stated result is that post-2022 changes to the code set, with F32.A given as an example, are handled correctly.